A student building his first Mac app wants a model to pull the title, date and location out of an event description. He would rather receive proper values that his Swift code can use than a paragraph of text to pick apart.

Apple's Foundation Models framework fits this need. It gives developers native access to models from Swift. According to Anthropic's June 8, 2026 announcement of Claude support for the framework, it is very easy to use and can return typed Swift values through guided generation in as few as three lines of code. Guided generation is the framework feature that produces those typed values, and they come from `@Generable` annotations. The three-line figure is a minimum, so the student's own task may take more. He would get his event details back as typed Swift values.